Where is the spec? A developer for a genealogy website asks this after being told to create an Amazon S3 bucket, a key, and roles for Anthropic using the team's internal provisioning library.

For customer-owned storage in Enterprise Frontier Safeguards (EFS, in beta), which places a workspace's Sealed Safety Data in your own cloud account, the CloudFormation template serves as the spec even when CloudFormation never runs. To collect what's needed in the Claude Console:

1. Open the **Create in AWS** step of the **Connect storage** dialog.
2. Select **CloudFormation** to download the template.
3. Select **Your own tooling** and note the external ID and the role ARNs.

Every setting then gets copied across, including the bucket's lifecycle rules, its S3 Inventory configurations, and its bucket policy. Approximations are risky because **Test setup** checks parts of the result against that template.